A DevOps engineer has just rewritten the deployment procedure he gives his coding assistant and wants only that piece checked for stale references. A report on everything he has configured would bury the findings he cares about.

Claude Code's `/doctor prompt-audit` command reviews instruction files for outdated or conflicting content. Run without an argument, it covers CLAUDE.md, CLAUDE.local.md and AGENTS.md files, along with the rules, skills, commands, subagents and output styles under `.claude/` and `~/.claude/`. To narrow it to a single file or directory, he passes the path:

```text
/doctor prompt-audit .claude/skills/deploy
```

This audits just his deploy skill and returns proposed edits that are applied only when he asks. The command needs Claude Code v2.1.283 or later, and it runs through the bundled `/claude-api` skill, so that skill must not be turned off.